**Telling Anthropic's crawlers to stay away**

A site that does not want to be crawled by Anthropic can say so in the way the industry already uses. One of Anthropic's stated principles for collecting web data is that its robots honor "do not crawl" signals. ClaudeBot, Claude-User and Claude-SearchBot pick up those signals from industry standard directives written in the site's robots.txt file, the file that holds a site's instructions for crawlers.